**Closing a Managed Agents session to further events**

Sometimes a conversation with an agent should accept nothing more, yet what happened in it is still worth reading later. Claude Managed Agents (beta) handles this with archiving, which blocks new events and leaves the history intact. A session in `running` status has to be stopped first, since it can't be archived: send `user.interrupt` by itself and let the session reach `idle`. The Python SDK call is `client.beta.sessions.archive`.

```python
client.beta.sessions.archive(session.id)
```